# How Practice Setting Changes the Regulatory Counsel Setup Interview

The Regulatory Counsel plugin (`regulatory-legal`) in Anthropic's claude-for-legal GitHub repository is configured through the `/regulatory-legal:cold-start-interview` skill. Shortly before the skill builds the watchlist of regulators to monitor, it asks what setting the user practices in. There are five choices: solo or small firm with no hierarchy, midsize or large firm, in-house, government/legal aid/clinic, and "My practice doesn't fit any of these." The answer shapes the gap-response process and the escalation entries, meaning who gets involved when a finding needs more than the user's own call. It is saved in the practice profile under `## Who's using this`.

The four standard settings lead to different questions:

| Setting | What the skill asks about | Effect on escalation |
|---|---|---|
| Solo / small firm (no hierarchy) | When the user pulls in outside counsel or a colleague for a second opinion | Escalation-chain questions are skipped; the field maps to *consult*, not *route for approval* |
| Midsize / large firm | The approval chain, billing thresholds, and who signs off above the user | The answers shape the profile's escalation entries |
| In-house | The escalation matrix, who the GC/CLO (general counsel or chief legal officer) is, and when something goes to the business | The answers shape the profile's escalation entries |
| Government / legal aid / clinic | Supervision structure and any restrictions on the practice | That setting's supervision chain is substituted |

Two rows depart most from the approval model. A solo lawyer is not asked "who approves a material gap response"; that question is reframed as one about seeking a second opinion. A government, legal aid or clinic user keeps the escalation structure, but its roles are relabeled with the ones used in that setting: supervising attorney, director, oversight committee.